Ingrid added a claude.ai chat to a local session in the Claude Desktop Code tab, then deleted the chat while tidying her sidebar. She assumes its contents are gone from her laptop.

They aren't. When a chat is moved with **Move to Claude Code** or added with `@`, Claude Code saves a copy on the computer. Later sessions can read that copy, and it can include the chat's files and tool results. Deleting the chat leaves it behind, and if an organization sets a custom data retention period for chats, that period doesn't cover the copy.

To remove it, Ingrid deletes the Code session, and deletes it on claude.ai/code too if it is listed there. Other copies may remain after that, and Anthropic keeps a copy of the session as well.